**A dial that changes more than the reasoning**

The team behind a grant-writing assistant on `claude-fable-5-2` wants one control for how much work the model puts into a draft. A developer has been treating the model's reasoning and that control as the same thing, and his config comments mix the two.

The Claude API separates them. Thinking is the work that Claude does before it answers. Effort sets how many tokens Claude spends on the whole response, and part of that is how often and how deeply it thinks. Effort is therefore the wider control: it covers the entire response, with thinking as one portion.

For the "how much work" control, effort is the match. As an example of the link, Claude Fable 5.2 thinks before almost every reply at `high` effort and higher. The value `adaptive` belongs to thinking as a type and is not an effort level.